When an application has a ceiling on what it may spend, some ways of saving seconds on the Claude API draw on that ceiling. The figure to track is the extra cost per task, and it has to fit within the limit. Two changes that call for this accounting are raising effort, the setting for how many tokens the model spends, and moving to a larger Claude model. A test of either one should record the added cost per task along with the time.